Ten brand problems, all rated high confidence, are sitting in a conversation window, and Femi, a marketing operations specialist, is copying them one by one into the team's task tracker. He knows that anything left in the chat will be forgotten.

With Asana or Linear connected, Claude can do that step itself after a brand audit in Claude Cowork. It turns each high-confidence finding into a task containing the filename, the rule and the fix, so the audit ends in the tracker where the team already works. Femi's team uses Asana, so he follows the audit with this request:

```
Create an Asana task in the Brand Compliance project for every high-confidence violation, assigned to the asset owner, with the filename, the guideline, and the corrected value in the description.
```